Who is allowed to call Claude through a Microsoft Foundry resource can be controlled with Azure RBAC (role-based access control) and your organization's existing identity management. The method that makes this possible is Microsoft Entra ID authentication, and it takes three steps:

1. Turn on Entra ID authentication for the Foundry resource.
2. Get an access token from Entra ID.
3. Send the token with each request as `Authorization: Bearer {TOKEN}`.

API keys are the other supported method on Foundry. For Claude Mythos models, use Entra ID tokens.